**Q: Could you walk me through what skill-creator's analyzer does, in order, when it's handed benchmark results?**

The analyzer agent in the skill-creator plugin follows six steps. It reads the benchmark data, analyzes per-assertion patterns, analyzes cross-eval patterns, analyzes metrics patterns, generates notes and finally writes the notes. The first step sets up the others. The analyzer opens benchmark.json, the file containing all run results, and notes the configurations that were tested, `with_skill` and `without_skill`. It also takes in the `run_summary` aggregates, which have already been calculated by that point. The last step saves the notes as a JSON array of strings at the given output path.